**How long will this Claude model stay on Bedrock?**

Looking up the retirement date that Anthropic gives for the Claude API may produce the wrong answer for a Bedrock workload. Lifecycle dates on a partner-operated platform come from the partner, so a model such as the deprecated Claude Sonnet 4.5 can follow a different timeline there. The current retirement date for any model on Bedrock is published on Amazon Bedrock's model lifecycle page.